**Why are input tokens higher on the second call of a tool loop?**

*I thought the follow-up request to the Claude Messages API would bill me only for the short tool result I added. Its `input_tokens` count is larger than the first request's. What's going on?*

Input grows as the loop proceeds, because the second request resends the first one and adds to it. It is billed for four things: the tool definition, the question, Claude's tool call, and the tool's result. In an example on `claude-opus-5-6` with one `get_weather` tool and one call, `input_tokens` was 610 for the first request and 720 for the second. Each response reports its count in the `usage` object, so you can compare the two requests directly.